Two identifiers from Microsoft Entra ID feed the configuration of Claude Desktop gateway single sign-on: the **Directory (tenant) ID** and the **Application (client) ID**. Both appear on the overview page of a registered application. No client secret has to be created, and no extra API permissions have to be granted. To obtain the two values, register an application with the account option **Accounts in this organizational directory only**. The path in the Microsoft Entra admin center is **Identity > Applications > App registrations > New registration**.